**ASDD, the Agent Harness and PR throughput at Mercari**

Agent-Spec Driven Development (ASDD) and the Agent Harness, both built by Mercari, were credited with a gain in PR (pull request) throughput. According to the description of Yu Nakai's Code w/ Claude 2026 session, they lifted PR throughput about 1.6x. The figure is approximate, written as "~1.6x", and it was stated for one group at Mercari: high-AI-usage engineers.